The kiosk in a makerspace lets each member have five exchanges with a tool-lending assistant per visit. Members complain of being cut off after two questions. The Python code raises its counter on every Claude API call, and questions that need lookups burn several calls each.

The unit to count is the assistant turn. In a tool loop, all the requests from the user's question to Claude's final answer make up a single assistant turn. Anthropic's inventory agent tutorial on `claude-opus-5-6` asks whether MUG-7 will sell out before a reorder lands, and its illustrative run takes three requests: one ends in a lookup of MUG-7, one in a lookup of SUP-2, and one in the answer. Together they are one turn. The kiosk should therefore count where the loop ends:

```python
if response.stop_reason != "tool_use":
    break
```

A `stop_reason` of `"tool_use"` means the turn continues with tool results.